A travel-itinerary app routes short questions to one Claude model and long trip plans to another. Its developer wants to pick up unfinished turns with a token on both routes, and needs to know whether each model allows that.

Resumable Messages, a beta on Claude Platform enabled with the header `resumption-2026-10-08`, is the feature that resumes a turn. It supports these model IDs:

- `claude-fable-5-2`, `claude-fable-5-1`, `claude-fable-5`
- `claude-mythos-5-2`, `claude-mythos-5-1`, `claude-mythos-5`
- `claude-opus-5-6`, `claude-opus-5-5`, `claude-opus-5`, `claude-opus-4-8`
- `claude-sonnet-5-6`, `claude-sonnet-5-5`, `claude-sonnet-5`
- `claude-haiku-5-5`

If the short-question route uses `claude-haiku-5-5` and the planning route uses `claude-opus-5-6`, both appear on the list, so the developer can enable the beta on each. The same check applies before moving either route to a different model: its exact ID should be among these fourteen.